The outreach log for a sell-side M&A process grows out of the record of who was sent the teaser, the anonymous one-page company summary, so recipients should be tracked. Before anything goes out, a review is required: "Always have the client and legal review before distribution". Both instructions appear in the Important Notes of the teaser skill, part of the Investment Banking plugin in Anthropic's GitHub repository anthropics/financial-services.